The team behind a wedding-planning assistant wants a recurring tidy-up chore for its Claude Console organization, but nobody knows what belongs on the checklist. The Admin API, which manages members, workspaces, invites and API keys programmatically, comes with recommended practices that fill it. Audit member roles and permissions regularly, archive unused workspaces, and delete pending invites that are no longer needed. Give workspaces and keys meaningful names and descriptions. For API keys, monitor usage, audit each key's `expires_at` (`null` means no expiration), and rotate keys periodically.

This Python SDK loop starts the key audit:

```python
client = anthropic.Anthropic()

for api_key in client.organization.api_keys.list(limit=10, status="active"):
    print(api_key.name, api_key.expires_at)
```

Rotation needs a step in the Claude Console, since new keys are created there. The Admin API can only read, rename, and change the status of existing keys.